The ability to keep secrets determines how an app is labelled in the Zoom plugin's `zoom-oauth` skill. A backend server is able to keep them, so it counts as a confidential client. A mobile app or an SPA is not able to, and the guidance for it is to use Proof Key for Code Exchange (PKCE). The term for this second kind of app is public client.